Sales reps at a commercial cleaning company upload contracts to a review agent, and the developer has written front-end logic that counts the files and tries to route big uploads differently. In Claude Managed Agents (beta, header `managed-agents-2026-04-01`), that guidance belongs in the system prompt. Once dynamic workflows are enabled through the `multiagent_20261001` type (unavailable on Amazon Bedrock), the agent determines when to start a workflow run, meaning a background program that runs many agents and merges their results. The prompt can name both the jobs that call for a run and those that don't:

```text
You review contracts. When you're asked to review more than a few contracts, start a workflow run that reads them in parallel and combines the findings. Review one or two contracts yourself, without a run.
```

This wording guides the choice, and the agent still makes it. Small jobs are worth excluding because every agent in a run uses tokens.